A carefully worded deny reason won't be seen by someone talking to Claude by voice: when the AI security server rejects a request there, the call typically stops with a general error message. Coverage has a gap too, since a small share of voice tool calls isn't sent to the endpoint, although prompts and the other tool calls are. Claude Enterprise organizations therefore shouldn't rely on Inference hooks alone to control voice mode.